**Getting 429s from a free OpenRouter model in my Zoom RTMS app. Does that mean I have to switch to a paid model?**

Switching isn't the remedy that the Zoom plugin's RTMS AI integration guide gives for this problem. The guide, in the anthropics/knowledge-work-plugins repository, lists rate limiting as a limitation of free OpenRouter models (Gemma, Qwen, DeepSeek) and says you may get 429 errors as a result.

Its suggested solution has two parts: "Implement retry with backoff, stagger requests." Retry with backoff means sending a failed request again after a wait. Staggering means spacing requests out so that they don't all arrive together. The guide does suggest a paid model as an option for a different limitation, the lack of image support in free models.